**Should I hardcode a list of model IDs so my renderer knows whether advice is readable, or does the response tell me?**

The response tells you. When a call to the advisor tool (a Messages API beta in which an executor model consults a stronger advisor model) succeeds, the `advisor_tool_result` block labels its payload in `content.type`. A value of `advisor_result` means plaintext in `text`, and `advisor_redacted_result` means encrypted data in `encrypted_content`. Here is the plaintext case:

```json
{
  "type": "advisor_tool_result",
  "tool_use_id": "srvtoolu_abc123",
  "content": {
    "type": "advisor_result",
    "text": "Close the input channel first, then wait on a WaitGroup..."
  }
}
```

Which variant arrives depends on the advisor model. If your code changes advisors partway through a conversation, write a branch for each value, since the history can then hold both kinds.